Saving $0.20 USD per session (95% confidence interval: $0.11 USD to $0.29 USD) came from bundling two edits onto a single, later request. The costlier schedule for this Claude Sonnet 5 triage agent raised effort and added a tool at requests 12 and 17, which rewrote 39,000 and 60,000 cached tokens and spent $0.23 USD per session on re-writes. Anthropic measured both schedules on August 24, 2026, with the 5-minute cache. The cheaper one waited for the first request after the first compaction, the point where the long history has been summarized.